"Hook doesn't execute" is the first of the common issues covered in the scripts README of the plugin-dev toolkit's hook-development skill. It lists three things to check when a Claude Code hook fails to run. The script needs a shebang line (`#!/bin/bash`), it must be executable (`chmod +x`), and its path in `hooks.json` must be correct, for which the README says to use `${CLAUDE_PLUGIN_ROOT}`.